One run in several crashes a documentation bot on `claude-opus-5-6`. The bot starts a site-wide link check that takes minutes and replies to the call with `status: "running"`. Its code then looks for a `wait` call in the next response and fails when none is there.

The assumption is wrong for async tools on the Claude Messages API. Claude calls the wait tool only when it has nothing else to do or say until a result arrives. The code has to handle two more responses. Claude may have other work, such as reading a page with another tool, and those calls are answered as usual, with the link report going in the next message sent after the check finishes. Claude may also tell the user something and end its turn without a tool call, in which case the report goes in a new `user` message.